Never merge what the end user said with what the application wants to announce. For agent loops running Claude Haiku 5.5 or Claude Sonnet 5.5 on the Claude Messages API, the two are kept in separate places. The user's words form a `text` block after the last `tool_result` in the `user` message. Reminders and other notices from the application come next, in a mid-conversation system message (a `role: "system"` entry in `messages`) that follows that `user` message.